**How do I record an eligibility list match in the Claude Console?**

*I found my customer on the EFS eligibility list, but my Console has no **Eligibility list version** control. And what would I do if the control were there but didn't offer the version I matched against?*

Those two situations have different fixes. When **Eligibility list version** is missing altogether, the Claude Console can't record a list match. For a customer you found on the Enterprise Frontier Safeguards (EFS) eligibility list, mark the customer with the API instead.

When the control is present but the version you matched against isn't listed under it, your first step is to match the customer against the newest eligibility list. The Console has no download for that list, so get it with the API.